A weather-briefing service for sailors wants a timeline of everything its tide-lookup helper did this morning. The developer's workaround was to keep a listener running and write each event to a file, but the listener started late and the file has a gap.

Claude Managed Agents (beta) can return that record on request. The helper's session thread, where a single agent works, has a list of past events, and iterating it gives the complete history. With the Python SDK:

```python
for event in client.beta.sessions.threads.events.list(
    thread.id,
    session_id=session.id,
):
    print(f"[{event.type}] {event.processed_at}")
```

Each line shows the event's `type` and its `processed_at` value, which is enough to build the timeline. Reconnecting the listener would not have filled the gap, since a thread's stream does not replay earlier events.